**Briefing: How dpa-review Handles Breach and Security Clauses**

This briefing covers one thread of the dpa-review skill, which belongs to the privacy-legal plugin in Anthropic's claude-for-legal repository and instructs Claude in reviewing a Data Processing Agreement (DPA).

**Drafting standard.** A breach clause should define what starts the clock, "discovery" or "confirmation", and how long the notice period runs. The skill regards "without undue delay" as vague. The neighboring security clause gets similar scrutiny: a promise of "appropriate technical and organizational measures" is empty unless an annex references specific controls or standards.

**Where the numbers come from.** The team's own breach timeline, like its notice periods and acceptable/unacceptable floors, is read from `## DPA playbook` in `~/.claude/plugins/config/claude-for-legal/privacy-legal/CLAUDE.md`. The regulatory floor is a separate matter of primary law, and Claude must research each regime's currently operative rule and cite primary sources before stating it.

**Health data.** For protected health information held by a HIPAA covered entity or business associate, the skill calls for timing aligned with HITECH: 60 days to the covered entity, 60 days from the covered entity to HHS, and a 500+ threshold for media. It also requires a Business Associate Agreement (BAA) layered with or integrated into the DPA per 45 C.F.R. § 164.504(e), a permitted-uses clause and subcontractor BAA flow-down. A commercial DPA lacking that flow-down for such data is, in the skill's view, a defect.

**Thin research results.** Should the configured legal research tool return little or nothing on a breach window, the "no silent supplement" rule has Claude report its findings and stop, without turning unasked to web search or model knowledge. The lawyer then chooses to broaden the query, try another tool, accept web results tagged `[web search — verify]`, or flag the point as unverified and stop.